**Q: Our Python job reads `programs.efs` from customer user profiles, and for two customers it came back as `None`. Is something broken with Enterprise Frontier Safeguards?**

That depends on whether your platform removed the eligibility mark, which flags a customer as eligible for Enterprise Frontier Safeguards (EFS).

If you took the mark off, an empty `programs.efs` is the expected result. If you left the mark alone, the empty value needs follow-up: it's the case called "A customer has no status," so work through the steps for that case.

The empty value looks different by language. It is `null` in general, `None` in Python and Rust, `nil` in Ruby, and `Optional.empty()` in Java. In C# and Go the field itself is named `Programs.Efs`.